**Running `save-agent-proxy-secret` with `sudo`**

`/usr/local/sbin/save-agent-proxy-secret` is the root-owned script that stores a token on the Linux VM of Claude Code's self-hosted Agent Proxy. Run it in your own terminal, paste the token only when the script waits for it, and check that it prints `Saved`:

```bash
sudo /usr/local/sbin/save-agent-proxy-secret
```

One exception applies. If `sudo -l` lists `log_input`, `log_ttyin`, or `LOG_INPUT`, `sudo` can record the token. In that case, sign in as root without `sudo` and run the script without it.